**Is there any hook in Claude Code that touches what the assistant shows on screen? I know hooks can run at session start, but I want to alter the reply text itself.**

The hook event you want is `MessageDisplay`, which was added in Claude Code 2.1.152. It lets a hook act on assistant message text as that text is being displayed, and it supports two actions: the hook can transform the text, or it can hide it. It is a separate event from `SessionStart`, the one you already know.